A subtitling studio's Python agent downloads clips from a client site and uploads caption files afterward. Its developer chose `/task` for downloads and `/task/uploads` for outgoing files, and got a configuration error.

The file policy in the browser toolset (beta in the Claude Platform Python and TypeScript SDKs) keeps the two locations apart. It rejects a download directory that is an upload root, lies inside one, or contains one. `/task` contains `/task/uploads`, so it fails. Sibling directories pass:

```python
from anthropic.tools.browser import BetaLocalFilePolicy

file_policy = BetaLocalFilePolicy(
    upload_roots=["/task/uploads"],
    download_dir="/task/downloads",
    expose_download_paths=False,
)
```

Recreating the old layout with a symlink would be a mistake even if no error appeared. The overlap check can miss a symlink, so it falls to the developer to confirm that no link makes the directories identical or nests one within the other.